**`setMode` in `PermissionRequest` hooks for Cowork cloud sessions**

A `setMode` update is something a `PermissionRequest` hook can include when it allows an action. In Cowork cloud sessions, Claude Code 2.1.300 (October 14, 2026) changed the handling so that this update is ignored. The allow itself is not discarded, because the rest of the approval still applies. The change was specific to Cowork cloud sessions.